"Cell 3: 2 poor, 1 watch, 9 OK" is the kind of count that a zone's block carries in the plant overview for a large floor. Every zone appears there as a single block, coloured by its worst machine. After the overview come separate schematics, one for each zone in the drawing's order and each with a legend line of its own. Floors with more than 60 confirmed machines are drawn this way, in the By area mode of the floor view in Claude for Manufacturing's `daily-production-report` skill.